# Decision guide: what should Claude Code do when Bash sandboxing fails?

Bash sandboxing in Claude Code limits where Claude's shell commands can write and which hosts they can reach. Turning it on does not guarantee that it runs, so you need to decide whether a failure should let work continue or stop it. The `sandbox.failIfUnavailable` setting makes a session require the sandbox.

## If work can continue without the sandbox

Watch for these signs that commands are no longer confined:

- The `/sandbox` command shows only the **Dependencies** tab, or `/status` lists `Sandbox not running`. Sandboxing failed to start, and Claude's shell commands can run unsandboxed. Fix the reason that `/sandbox` or `/status` shows and restart Claude Code.
- `Sandboxing is disabled for the rest of this session` appears. Initialization failed, so Claude Code refused the command that Claude tried and turned sandboxing off. Later commands in that session run unsandboxed. A restart retries sandboxing.

## If commands must not fall back to running unsandboxed

Turn on `sandbox.failIfUnavailable`. The next time sandboxing fails, Claude Code refuses sandboxed commands instead of running them unsandboxed. A session that requires the sandbox can produce two errors:

| Message | What happens | Fix |
| :- | :- | :- |
| `sandbox required but unavailable` | Claude Code exits at startup | Fix the stated reason, such as a missing `bubblewrap` or `socat` package. On native Windows or WSL1, run Claude Code in WSL2. |
| `Sandbox is required` | Commands are refused | Fix the reason after `but failed to initialize:` or `stopped being available in this session:`, then restart Claude Code. |